Tines appears as a plugin in the Claude marketplace on claude.com, at the address https://claude.com/marketplace/plugins/tines. Its listing carries the tagline "Securely deploy servers in a matter of seconds in Tines". The page also offers an "Add to Claude" option, marked as opening in a new tab. The servers that the listing goes on to describe are custom MCP servers built in Tines.